# How to specify an output format in a Claude prompt

Precision is the core of this technique for the Claude API. Define the output you want as JSON, XML or a custom template, so that Claude follows each formatting element your application requires.

## For JSON, name every key

List each key and follow it with its type or its permitted values. This instruction for analyzing customer feedback shows the pattern:

```text
Analyze this feedback and output in JSON format with keys: "sentiment" (positive/negative/neutral), "key_issues" (list), and "action_items" (list of dicts with "team" and "task").
```

Here `"sentiment"` is limited to three values, `"key_issues"` is declared a list, and each entry in `"action_items"` is a dict with two named fields.

## For XML, show a template with placeholders

A placeholder is a dummy value that demonstrates how a field should look. Put one in each element, and write `...` after an element that repeats:

```text
<regional_performance>
    <region>
        <name>Region Name</name>
        <revenue>$0.00</revenue>
        <growth>0.0%</growth>
    </region>
    ...
</regional_performance>
```

The value `$0.00` signals a dollar amount with two decimals, and `0.0%` signals a percentage with one. The `...` line shows that more `<region>` entries follow the first.

## Check whether prompting is the right tool

Before writing a JSON instruction like the one above, ask whether the result has to conform to a schema. If it does, use the structured outputs feature of Claude Platform instead. Keep the prompt-based approach for cases that call for more flexibility than a schema permits.